Sequence alignment in a plant-breeding company's Rust assistant runs for minutes, and researchers would like Claude to pull up trial notes in the meantime. The developer needs a way to reply "not done yet" and considers `error_result()`, since no real output exists at that point.

Async tools on the Claude Messages API are the match: the call gets a `tool_result` with a running status right away and the alignment output in a second `tool_result` later. In the Rust SDK, the running result starts from the tool call itself:

```rust
call.result("Started the alignment. It is still running.")
    .status(ToolResultBlockParamStatus::Running)
```

`error_result()` doesn't work as the starting point. It sets `is_error`, and a `tool_result` block can't have both `is_error` and `status`.

The request also has to declare the wait tool, which Claude calls when it has nothing left to do or say:

```rust
.add_tool(WaitTool20261101::new().max_wait_seconds(600))
```